**Q: Our team's workstations run a mix of Fedora and RHEL. Now that Claude has a Linux desktop app, can we roll it out to everyone?**

Not on those machines. The Claude desktop app for Linux is in beta and supports only Debian-based distributions today, so Fedora and RHEL aren't supported yet.

The requirements are Ubuntu 22.04 or later, or Debian 12 or later, on x86_64 or arm64. Other Debian-based distributions that meet those requirements may work, though they aren't officially tested. For workstations on distributions that aren't Debian-based, run the Claude Code CLI, the command-line version of Claude Code, instead.